A `message_batch` object comes back from the cancel endpoint of Claude's Message Batches API. This sample has nine top-level fields. `cancel_initiated_at` is set to a timestamp, while `ended_at` and `results_url` are `null` and `processing_status` is `canceling`.

```json
{
  "id": "msgbatch_013Zva2CMHLNnXjNJJKqJ2EF",
  "type": "message_batch",
  "processing_status": "canceling",
  "request_counts": {
    "processing": 2,
    "succeeded": 0,
    "errored": 0,
    "canceled": 0,
    "expired": 0
  },
  "ended_at": null,
  "created_at": "2024-09-24T18:37:24.100435Z",
  "expires_at": "2024-09-25T18:37:24.100435Z",
  "cancel_initiated_at": "2024-09-24T18:39:03.114875Z",
  "results_url": null
}
```